**Logging every way a turn can end**

Priya, a platform engineer, writes a line to a log each time Claude Code finishes answering. Her log has gaps. Turns where she pressed `Esc` are missing, and so are turns that died on a rate limit.

Her script is a hook, a handler that Claude Code runs automatically at a lifecycle event, and she attached it to `Stop`. The `Stop` event runs when the main Claude Code agent has finished responding. It does not run after an interrupt or an API error.

To cover those endings she adds two more events. `Interrupt` handles interrupted turns and requires Claude Code v2.1.335 or later. `StopFailure` runs instead of `Stop` when an API error ends the turn. For both events, Claude Code ignores the hook's output and exit code apart from `terminalSequence`, so they suit logging, alerts and cleanup.